Guessing at typical quality clauses is ruled out when a plant's standard clause set, normally gathered by the `onboarding` setup skill, is absent. Only the clauses on the part's current record are listed, and all of them together are marked unverified. A missing RFQ template is replaced by a neutral structure that still includes each package section, with a notice that the controlled template could not be used. Both fallbacks belong to `supplier-quote-request` in the Claude for Manufacturing plugin.